Henrik, a freelance mobile developer, remembered that he could once edit his custom launch instructions, reopen a Claude Code conversation with `--continue`, and have the new wording apply straight away. After an update, the same habit stopped working.

A version boundary explains it. By default, Claude Code records the system prompt on a conversation's first request and reuses it until compaction. Before v2.1.265, passing any system prompt flag, such as `--system-prompt` or `--append-system-prompt`, turned that recording off unless `--system-prompt-snapshot on` was passed too. His older sessions therefore had no recorded prompt to reuse.

On such an older version (the snapshot flag requires v2.1.257 or later), keeping recording on looked like this:

```bash
claude --append-system-prompt "Always use TypeScript" --system-prompt-snapshot on
```

On his updated install, Henrik needs the opposite setting. Passing `--system-prompt-snapshot off` makes Claude Code rebuild the prompt on every request while he edits the wording.